**What Terraform reports about each vault credential**

For every credential in a vault, the Anthropic Terraform provider (public beta) exposes an identifier of the form `vcrd_...` in `id`, a readable label in `display_name`, the owning vault in `vault_id`, arbitrary string key-value pairs in `metadata`, and authentication settings in `auth`. Timing comes from the RFC 3339 values `created_at` and `updated_at`, plus `archived_at`, which stays null for a credential that has not been archived. These eight attributes make up each element of `items`, the read-only result list of the `anthropic_beta_vault_credentials` data source.

```hcl
output "credential_names" {
  value = { for c in data.anthropic_beta_vault_credentials.example.items : c.id => c.display_name }
}
```